The cache read multiplier in Claude API prompt caching sets the price of cache hits and refreshes relative to base input, and it varies by model. It is 0.025x on Claude Fable 5.2, Claude Mythos 5.2, Claude Fable 5.1 and Claude Mythos 5.1. It is 0.05x on Claude Opus 5.6, Claude Opus 5.5, Claude Sonnet 5.6 and Claude Sonnet 5.5. All other models use the standard 0.1x.